**Q: Our hook uses `updatedMCPToolOutput` to change results after a tool runs. As far as I know that trick is limited to MCP tools. Still true in the TypeScript Agent SDK?**

That limit is out of date. `updatedMCPToolOutput` is deprecated in the TypeScript Agent SDK, and its replacement, `updatedToolOutput`, works for all tools. Switch your `PostToolUse` hook to the newer field, which is typed `unknown`:

```typescript
return {
  hookSpecificOutput: {
    hookEventName: "PostToolUse",
    updatedToolOutput: newOutput,
  },
};
```

Here `newOutput` stands for the value your hook computed. A `PostToolUse` hook's `hookSpecificOutput` can also carry two optional strings: `additionalContext`, and `classifierContext`, a short note for the auto mode permission classifier.